**Claude Desktop through a third-party provider: designs and slide decks**

Claude Desktop now supports designs and slide decks for organizations that run it through a third-party provider. These organizations can ask Claude for a design or a slide deck and then edit it. The capability is in beta, and Anthropic's Claude changelog gives the requirement as Claude Desktop version 4.16336.0 or later.